Priya runs engineering for a tutoring company. Her team has already decided that lessons will be scheduled by their own server calling Zoom directly, and now she needs to know which endpoints to call, what authorization they need and why some calls fail.

The partner-built Zoom plugin in Anthropic's knowledge-work-plugins GitHub repository has a skill for this stage: `build-zoom-rest-api-app`, written as `/build-zoom-rest-api-app` and stored at `skills/rest-api/SKILL.md`. It is a reference skill for the Zoom REST API, the interface through which programs manage Zoom resources.

It fits Priya because of its timing. The skill is meant for use after an API-based workflow has been chosen, and she has made that choice. It covers five needs: endpoint selection, resource-management patterns, OAuth requirements, rate-limit awareness and API error debugging. Her three questions map to the first, the third and the last.